Cutting cost, managing context and boosting intelligence are the three aims that Anthropic set for one of its Code with Claude sessions. The format announced for reaching them is live demonstration: in Anthropic's words, "we'll show you how to put our latest platform capabilities to work." The session built around these three aims is titled "Getting more out of Claude Platform."